**Q: We route traffic across several Claude models. Where can I count on changing effort with a message instead of the top-level parameter?**

That feature is per-message effort: a `role: "system"` message with `content: []` and `output_config: {effort: ...}`, which changes effort for later turns without invalidating the messages cache. It needs the beta `mid-conversation-output-config-2026-07-01`.

The supported models are Claude Fable 5.2, Claude Mythos 5.2, Claude Fable 5.1, Claude Mythos 5.1, Claude Opus 5, Claude Opus 5.6, Claude Opus 5.5, Claude Sonnet 5.6, Claude Sonnet 5.5, and Claude Haiku 5.5 with thinking on. Availability also depends on the platform, so your router should check both model and platform.

This list is shorter than the one for ordinary mid-conversation system messages. Claude Opus 4.8, Claude Fable 5, and Claude Mythos 5 accept those messages but are not listed for per-message effort.